**One configuration for three hundred laptops**

Fatima administers developer machines at a software company. She emailed everyone a standard Claude Code settings file, but people edit their copies and individual projects set their own values, so the tooling drifts apart.

Managed settings solve this. They are Claude Code settings that IT or DevOps enforces across the whole organization, and neither user settings nor project settings can override them. They are intended for security policies, compliance requirements, or standardized tooling across a fleet, the last being Fatima's case.

She has two delivery routes. One delivers the settings from Anthropic's servers through the admin console. This server-managed delivery applies only on eligible configurations, so she should confirm that hers qualifies. The other deploys the settings to the devices themselves, at an OS-level path outside `~/.claude`, the directory that holds a user's own defaults.